**Q: The letter says we have to respond by a certain date. How does the claude-for-legal demand triage treat that date, and which other dates does it look at?**

The deadline triage step of the `/demand-received` skill, in the litigation-legal plugin, sorts dates into three kinds. First is the sender's stated deadline, which is noted but, in the skill's view, does not bind the recipient. Second is the internal deadline for deciding, often the stated deadline minus 5 business days so there is time to draft and approve. Third are legal deadlines: statutes of limitations, contractual cure periods and procedural requirements. The skill tells Claude to flag any legal deadlines that are tight and to calendar them.